**Q: We keep a local index of memories from a Managed Agents memory store. When the store is deleted, do I get a delete webhook per memory so I can remove them one by one?**

No. Deleting a memory store in Claude Managed Agents cascades to its memories and their versions without any per-memory events. The single `memory_store.deleted` webhook is the signal, so when it arrives, clear everything in your index that belongs to that store. Record which store each memory came from ahead of time, because no object is left to fetch and the event is final.

`memory_store.deleted` also fires when the deleted store was already archived. More generally, individual memories and memory versions emit no webhook events at all. For per-memory change tracking on a live store, poll the memory-versions endpoints.